Priya freelances as a web developer and pays for a Max subscription. A colleague once sent her a shell alias that launches Claude Code with an extra flag, `--enable-auto-mode`, and she wonders whether she still has to carry it around and whether her plan qualifies at all.

Claude Code 2.1.111, released April 16, 2026, answered both questions about auto mode. First, it made auto mode available to Max subscribers when they use Claude Opus 4.7. Both conditions mattered: the availability announced in that release was for the Max plan together with the Opus 4.7 model. Second, auto mode stopped requiring the `--enable-auto-mode` flag. On 2.1.111, Priya could drop the flag from her alias and select Opus 4.7 as her model.